The `data_retention_exemption` status on a Claude API user profile needs repeated checking after it first turns `active`. It reflects Anthropic's approval of an end customer (a platform's customer) for zero data retention (ZDR), and Anthropic can withdraw that approval. A request sent through the wrong workspace raises no error. The platform therefore reads each status on a schedule, and when one has stopped being `active`, it returns that end customer's requests to the workspace with 30-day retention.